`multiagent.multiagent_20261001.advisor.enabled` is a nested block of the `anthropic_beta_agent` data source, which retrieves a Claude Managed Agents agent in the Anthropic Terraform provider. Its parent, `advisor`, reports whether the session's primary thread can consult an advisor model. The `enabled` block holds exactly one attribute, `model`, a read-only String whose value is the advisor model id.

```
multiagent.multiagent_20261001.advisor.enabled   model (String)
```